**Q: Two shortcuts stopped working for me in Claude Code: the arrow keys no longer flip through my `/btw` questions, and Ctrl+E does nothing on permission prompts. Did I break my config?**

Your config isn't needed to explain either one, as both came from Claude Code 2.1.257, released September 1, 2026.

History browsing for `/btw`, the side-question command, moved from plain `←`/`→` to `Shift+←`/`Shift+→`. The `[` and `]` keys work as an alternative. These keys step through your recent side questions and bring you back to the live answer.

Ctrl+E is a different story. It used to show an explanation of the command on Bash and PowerShell permission prompts, and that release removed it.